**Five states of a Zoom cloud recording and their identifiers**

Five recording states appear in the Zoom plugin's cloud recording guide for the Windows Video SDK (anthropics/knowledge-work-plugins). A recording that halted because storage is full is reported as `RecordingStatus_DiskFull`. While the connection to the recording service is being made, the value is `RecordingStatus_Connecting`. A recording that has started shows `RecordingStatus_Start`, a paused one shows `RecordingStatus_Pause`, and one that has stopped shows `RecordingStatus_Stop`. All five are values of the type `RecordingStatus`.